`max_wait_seconds` accepts whole numbers of seconds from `1` through `86400` on the wait tool (`wait_20261101`), which Claude calls to pause for slow results under async tools on the Claude Messages API. The value is the longest that a single wait can last. The property is optional, and the API reports it to Claude without enforcing it. A 30-minute limit looks like this:

```json
{ "type": "wait_20261101", "name": "wait", "max_wait_seconds": 1800 }
```

Async tools work on Claude Opus 4.8 and newer models.